MCP Apps is an optional extension to the core Model Context Protocol (MCP) that lets servers deliver interactive user interfaces to host applications. Because it is optional, existing MCP implementations continue working without changes. Clients and servers that want it must negotiate it explicitly through the extension capabilities mechanism. This backward compatibility was stated in SEP-1865, the proposal created on 2025-11-21, which has since reached Final status and is kept as a record of the design as accepted.